Anthropic's "Zero Trust for AI Agents" guide says that recovering from agent memory poisoning depends on preparation. It recommends versioned memory stores, which allow rollback to known-good states, and quarantine procedures, which isolate suspected content for forensic analysis before it is deleted. Teams are advised to test their rollback procedures before an incident happens and to define clear criteria for when a full memory purge is warranted and when targeted remediation is the better response.